**Training in the scArches example**

The scArches example in the scvi-tools label transfer reference, from the bio-research plugin in Anthropic's knowledge-work-plugins repository, trains only the query-specific parameters. scArches extends an existing scANVI reference model with new query data, and `scanvi_query` is the model built from that reference for the query cells. Its training call sets `max_epochs` to 200 and passes a weight decay of 0.0 through `plan_kwargs`.

```python
# Train only query-specific parameters
scanvi_query.train(
    max_epochs=200,
    plan_kwargs={"weight_decay": 0.0}
)
```